Saving tokens, at the risk of some lost accuracy on harder steps, is the expected effect of a prompt such as "Prioritize responding quickly rather than thinking deeply. When in doubt, respond directly." The opposite effect, more thinking, comes from wording like "Think carefully and step-by-step before responding; this problem is harder than it looks." Anthropic offered both in April 2026 as examples of prompting directly for a thinking rate when using Claude Opus 4.7 with Claude Code.